**Advertising an extension after promotion to Core (SEP-3392)**

SEP-3392 (Extension Lifecycle, created 2026-09-25) keeps a Model Context Protocol (MCP) extension advertised after its feature is promoted into a core protocol revision R. Protocol revisions are negotiated per request, so a client cannot know in advance whether a server supports R. A client that still supports earlier revisions should keep advertising the extension identifier, which lets it work with servers on either side of R. Once both sides are on R, the core behavior needs no negotiation. A peer stops advertising when it supports no revision earlier than R.